Code with Claude: Extended, Anthropic's second event day for independent developers and early-stage founders, was not going to be livestreamed, according to Anthropic's information for the Tokyo edition on 11 June 2026. The company said that the sessions would be recorded instead, and that those recordings would be made publicly available after the event.